**Pinning a proxy in Claude Desktop on 3P**

Pinning a proxy from managed configuration makes Claude Desktop on 3P use a specific proxy whatever the device's OS settings say. It covers the app, the agent (the Claude Code engine that runs each session), and, on macOS and Windows, the sandboxed shell where the agent's task commands execute. An administrator sets one of two keys: `egressProxyUrl` for a proxy address or `egressProxyPacUrl` for a PAC (proxy auto-configuration) script. Pinning requires Claude Desktop 1.44121.1 or later. Earlier releases ignore both keys and continue to follow the OS proxy settings.